A video-production assistant starts long render jobs and tells Claude the job is still in progress. The developer notices that, although old tool output is being removed automatically, everything about those render jobs stays in the prompt, even after they finish.

That is the defined behavior of `clear_tool_uses_20250919`, the tool result clearing strategy in the Claude API's context editing beta (header `context-management-2025-06-27`). With async tools, an application can answer a tool call with `status: "running"`. The strategy never clears a call answered that way, and it never clears any of that call's results, even once the call has ended.

Such calls are also left out of the strategy's counting. They don't count for `keep`, and they don't count for a `trigger` expressed in `tool_uses`. Their tokens stay in the prompt, so the developer should plan for the render jobs' content to occupy context.